**Teammate says there's a new Haiku. When did it ship, and what do I put in the model field?** *I guessed `claude-haiku-5.5` with a dot, copying the product name.*

The model is Claude Haiku 5.5, and Anthropic released it on October 7, 2026. Your guess is close, but the version number in the ID is written with a hyphen. On the Claude API, the model ID, meaning the string that tells the API which model should handle a request, is:

```
claude-haiku-5-5
```

The dotted form "5.5" belongs to the display name. That exact string is the Claude API ID; Amazon Bedrock uses prefixed versions of it.